Planning a migration away from a legacy model, such as a move from Claude Opus 4.8 to Claude Opus 5.6, involves knowing where the older model stands in its lifecycle and what Anthropic has committed to about its retirement. Both answers are kept in one place that covers all Claude models. That place is the Claude Platform page named "Model deprecations", at https://platform.claude.com/docs/en/about-claude/model-deprecations.